**Is there a separate streaming URL for the Claude API? I can't find one and I'm calling it with cURL.**

You use the regular endpoint. Streaming is turned on by adding `"stream": true` to the JSON body sent to `https://api.anthropic.com/v1/messages`, and the headers match those of a basic Messages API request:

```bash
curl https://api.anthropic.com/v1/messages \
  -H "Content-Type: application/json" \
  -H "x-api-key: $ANTHROPIC_API_KEY" \
  -H "anthropic-version: 2026-10-21" \
  -d '{
    "model": "claude-opus-5-6",
    "max_tokens": 64000,
    "stream": true,
    "messages": [{"role": "user", "content": "Write a haiku"}]
  }'
```

What changes is the response format. It comes back as a stream of Server-Sent Events (SSE), beginning with a `message_start` event and ending with `message_stop`.